**How Claude participates (Claude Tag setting)**

**How Claude participates** is a setting on a channel's Configure page in Claude Tag, the page on claude.ai where you tailor Claude's behavior for one Slack channel. It governs automatic replies: whether Claude responds in that channel when nobody has @-mentioned it. The Configure page is one of several places where this behavior can be changed.